A streaming-radio company manages every workload with Kustomize overlays. Its platform team wants claude.ai to reach a playlist-scheduling MCP server and assumes the deployment can generate its own certificates.

With a Claude Enterprise MCP tunnel, the deployment tool narrows the certificate choice. Installing the tunnel stack with `kubectl apply` or Kustomize requires **Your own server certificate**: the team creates a dedicated certificate authority (CA), and it issues and renews the proxy's server certificate.

Sharing a CA imposes a separate limit. When several clusters use one CA, the option must be **Your own server certificate** or **Your own CA**, and **Setup token** is ruled out. A team deploying to two clusters with Helm could pick either of those two, but the radio company's use of Kustomize leaves only the first. Its Owner can skip creating a setup token.